Two new analysts were joining Huda Ncube's security team on Monday, and she also had a backlog of issues with no agreed order for fixing them. She wondered whether one tool could help with both jobs through plainly worded questions.

The Miggo listing in the Claude marketplace names both uses. Miggo's extension is an MCP server that connects Claude to a user's Miggo security environment, and the listing says users can "use natural language to assess risk, investigate threats, onboard security teams, and prioritize remediation across your entire environment." Huda's new hires fall under onboarding, and her backlog falls under prioritizing remediation, meaning deciding what to fix first. Going by the listing's description, she would connect the extension and put her requests to Claude in ordinary sentences.